Dmitri scheduled a nightly cleanup task for his support bot, which uses the Claude Agent SDK. The task makes one brand-new call asking to condense the day's conversation, and the conversation never gets any smaller.

The cause is that a fresh one-shot `query()` call begins with empty context. The `/compact` command works by summarizing older messages, and a new call has no older messages in it. The day's chat belongs to a different session.

Dmitri has to send `/compact` where prior turns exist. One place is streaming input mode, in which several prompts travel over a single connection. Another is a resumed session, which he reaches by passing a session ID to the `resume` option. Continuing a conversation also works, with `continue: true` in TypeScript or `continue_conversation=True` in Python. A `compact_boundary` system message then confirms that compaction ran.